Whether to open a new matter for an incoming cease-and-desist letter is the user's decision. Claude's part is limited to an offer: if there is no matter yet and the matter is material, it is told to propose `/ip-legal:matter-workspace new <slug>` with the details pre-populated. Making the matter-creation call is listed among the things the skill does not do. The skill in question is `/ip-legal:cease-desist`, in the ip-legal plugin of Anthropic's claude-for-legal repository.